The compiler rejects one line in a used car listing tool. Its Java developer switched a photo request to the Claude API's beta messages call, saw that many beta type names start with `Beta`, and guessed the method name `addUserMessageOfBetaContentBlockParams`.

That guess is wrong. On the beta `MessageCreateParams.builder()` in the Claude Java SDK, the call that adds a user message made of content blocks is `.addUserMessageOfContentBlockParams(...)`, the same name as on the non-beta builder. What changes is the item type: it takes `BetaContentBlockParam` items, such as an image made with `BetaContentBlockParam.ofImage(...)` around a `BetaImageBlockParam`.

```java
// carPhoto was built with BetaImageBlockParam.builder()...build()
.addUserMessageOfContentBlockParams(List.of(
    BetaContentBlockParam.ofImage(carPhoto)))
```

Two packages define a `MessageCreateParams`. For `client.beta().messages()`, import the one in `com.anthropic.models.beta.messages`.